A marine biologist back from a long field season clicks the icon of the research app she installed last year and wonders why colleagues say it no longer exists. The app was the standalone Claude Science desktop app, and it has closed. Claude Science has moved into Claude, where it is now something a person turns on instead of a separate program to download.

For her, this means working in Claude itself. Claude Science there adds tools for scientific research to chats on web, desktop, and mobile. She can visit claude.ai/science to see whether it is on for her. Because she used the old app, claude.ai/move-claude-science is where she adds a copy of her earlier work to Claude. If her lab is on a Team or Enterprise plan, an admin may need to allow that move first.